**Are thinking parameters and effort equally hard on the Claude API prompt cache? I treat them as one knob.**

They're similar, with different guarantees, and the reach of both depends on the model.

A change to thinking parameters always invalidates the messages cache. On models that render the thinking configuration ahead of the tools and system prompt, it invalidates the tool and system caches as well.

A change to `output_config.effort` can invalidate the messages cache, and on some models the tool and system caches too. One case doesn't count as a change: sending the default effort value explicitly is equivalent to omitting it.